**`accepted_risk` and `completed` activities facing a `null` attestation**

`accepted_risk` and `completed` are handled differently when the newest stored `attested`, `changed`, or `renewed` activity meets `attestation` `null` in Compliance API Security posture results. `accepted_risk` alongside `status` `passed`, `matches_profile`, or `exceeds_baseline` is Expected; store a placeholder, a stand-in kept apart from your activities. `completed` is Expected with nothing to compare when `status` is neither `not_attested` nor `failed` with `null` `current_value`, apart from the case where a failing check may show as Passed. If no earlier decision-table row fits, it was most likely cleared: store a placeholder and flag once for review.